Every Monday, a recruiter named Sofia needs the candidates at the interview stage, ordered for her review, with only a couple of fields shown. Her candidates are rows in a Notion database, and the notion-api skill in anthropics/claude-tag-plugins says rows are queried through the data source, the part of a database that owns its schema and rows:

```
POST /data_sources/{id}/query?filter_properties=PROPERTY_ID
{filter?, sorts?, start_cursor?, page_size?}
```

All four body fields are optional. Sofia uses `filter` to select the interview stage and `sorts` to order the results, while `start_cursor` and `page_size` handle paging. The endpoint returns page objects. The `filter_properties` query parameter is repeatable, so she adds one `?filter_properties=PROPERTY_ID` entry for each field she wants.